Olu is halfway through writing a Claude Code plugin, a directory of components that Claude Code loads as one unit. It sits in `~/projects`, and he wants to try it out right now without installing unfinished work.

The `--plugin-dir` flag does this. From the directory that contains the plugin, he runs:

```bash
claude --plugin-dir ./my-first-plugin
```

Claude Code starts with the plugin loaded for that one session, and nothing is installed. Olu can then run its skills, for example `/my-first-plugin:hello`. Since he passes the path at startup, the plugin directory can live anywhere he likes.

One limit is worth remembering: the plugin loads only in sessions started with `--plugin-dir`. If Olu opens Claude Code tomorrow without the flag, the plugin's skills won't be there.